Git refusing to work in a checkout directory on a Claude Code self-hosted runner (public beta, Team and Enterprise plans) can come from mismatched ownership: the directory belongs to one uid while the runner process runs under another. The fix is a single line in the Dockerfile that builds the runner image, which adds a system-level `safe.directory` entry:

```dockerfile
RUN git config --system --add safe.directory '*'
```